An engineering lead is writing an onboarding note for new hires on her mobile team. One paragraph should name exactly which actions their agent has for compiling and shipping the app, so that nobody has to guess. She needs the precise identifiers.

The Expo connector on the Claude marketplace lists six build tools, each beginning with `build_`:

```
build_run
build_cancel
build_info
build_list
build_logs
build_submit
```

These sit alongside the connector's builds and submissions feature, which covers starting, cancelling and inspecting cloud builds, reading build logs, and submitting to the App Store and Google Play. Her note can therefore point to `build_run` and `build_cancel` for starting and stopping, `build_info` and `build_list` for inspecting, `build_logs` for logs, and `build_submit` for submission. It should add that submitting requires an Apple or Google developer account connected on expo.dev.